Existing Priority Tier commitments on the Claude API run for 1, 3, 6, or 12 months. That duration is one of a commitment's four components, alongside input tokens per minute, output tokens per minute, and a specific model version. Priority Tier is the legacy service tier that prioritizes an organization's requests over all other requests. Because commitments are no longer available for purchase, the four durations describe only agreements already in place. Holders can continue using Priority Tier through the contract end date, and anyone who needs guaranteed capacity should contact Anthropic sales.